**Q: Do I have to sit and watch while Cowork reconciles my statements? And how would I know if it needs me?**

You don't have to watch it. While a task runs in Claude Cowork, open a new session from the sidebar and use it for other work. When the running reconciliation needs your attention, a grey dot appears in the sidebar. If you started the task from the Claude Desktop app and it relies on files on your computer, leave the app open in the meantime, since Claude reaches your local files through the app while it is open.